Competitive-landscape tables are built from site data, so the facility, city and country of every site must be preserved for any trial that is active, enrolling by invitation, not yet recruiting or recruiting. Other values are copied without change as well: a phase is stored in a list like `["PHASE2"]`, a status in capitals like `COMPLETED` or `RECRUITING`, and a date as YYYY-MM or YYYY-MM-DD, whichever the registry provides. These rules govern the trial records written by the Clinical Trial Forecast skill in anthropics/life-sciences.